A proposed rule or starting grant must fit inside the signed ceiling on what it allows, with no credit for what it denies. With OpenShell 0.1.2 the prover subtracts denials, even a path-less one that OpenShell never enforces, so the agentpolicy tool strips them out before proving. Denials go in the ceiling instead, each with both a method and a path, and one missing either makes all proofs against that ceiling fail. This is how the openshell-policy quickstart in anthropics/claude-quickstarts handles `deny_rules`.